`page.data` holds the Security posture activities that one call to the Compliance API Activity Feed returns in the scheduled read loop below. The loop stores each activity whose `id` is missing from `stored_ids`, stops when `page.has_more` is false, and otherwise takes `page.last_id` as the cursor for the next call.

```text
query = activity_types[]=org_security_control_attestation_updated
      & created_at.gte={now - 4 hours}
      & order=asc
      & limit=5000
cursor = null
loop:
  if cursor is null:
    page = GET /v1/compliance/activities?{query}
  else:
    page = GET /v1/compliance/activities?{query}&after_id={cursor}
  for activity in page.data:
    if activity.id is not in stored_ids:
      store(activity)
      add activity.id to stored_ids
  if not page.has_more: break
  cursor = page.last_id
```